Luis has inherited a workspace from a departed colleague and finds skills he does not recognize. He wants to know which ones were written in-house and which arrived another way.

The `anthropic_skills` data source in the Anthropic Terraform provider (public beta) lists skills in `items`. Each item's `source` is a nested object, and its read-only `type` string says where the Skill comes from. There are four values:

- `"custom"` means authored by the platform user and private to their workspace.
- `"anthropic"` means published by Anthropic, shared and read-only.
- `"anthropic_example"` marks an Anthropic-published sample Skill.
- `"plugin"` means resolved from an installed plugin.

Because `source` is an object, Luis reads `source.type` to get the string:

```hcl
data "anthropic_skills" "all" {}

output "origins" {
  value = { for s in data.anthropic_skills.all.items : s.id => s.source.type }
}
```